Suppose a workload needs to call the Claude API in a workspace other than the organization's default one. Whether it authenticates with a Workload Identity Federation token or with an organization-scoped service account key, the identity behind that credential has to be added to the target workspace as a member first. That identity is the service account (`svac_...`). Only the default workspace needs no such step, since every service account is already a member there.